# Study sheet: web search, fast mode, and tool search across Claude Code providers

Some Claude Code features work in the local CLI but depend on a server-side capability that not every provider exposes. Web search and fast mode are two of them.

| Provider | Web search | Fast mode |
|---|---|---|
| Claude subscription | Yes | Yes, Owner-enabled on Team and Enterprise |
| Anthropic Console | Yes | Yes, Opus 5 needs provisioning |
| Amazon Bedrock | No | No |
| Claude Platform on AWS | Yes | No |
| Google Cloud (Anthropic managed) | Yes | With conditions |
| Google Cloud (Google managed) | Opus 4, Sonnet 4, Haiku 4.5, and later models | With conditions |
| Microsoft Foundry | Yes | No |

Tool search is a separate feature that belongs to Claude Code's MCP server support. It isn't supported on Microsoft Foundry deployments hosted on Azure. On Google Cloud (Google managed), it isn't supported on models earlier than Claude Opus 4.5, Claude Sonnet 4.5, and Claude Haiku 4.5.

**Practice questions**

1. *Which provider has no web search at all?* Amazon Bedrock.
2. *Which three providers lack fast mode?* Amazon Bedrock, Claude Platform on AWS, and Microsoft Foundry.
3. *A developer uses Opus 4 on Google Cloud (Google managed). Which search features work?* Web search is available, and tool search is not, because Opus 4 is earlier than Claude Opus 4.5.
4. *A Team plan member cannot use fast mode. What should they check?* Whether an Owner has enabled it.